A woman who runs three bakeries is about to sign for a fourth storefront. The landlord has sent a long commercial lease as a PDF, and she wants to know what rent she will pay over time, which dates matter, and where the risks lie. She also wants to read the original wording behind each point.

CREparser Lease Abstraction, a plugin listed in the Claude marketplace, is meant for this job. To abstract a lease is to pull its main content into a summary. According to its listing, the plugin abstracts commercial real estate leases into four things: key terms, rent schedules, critical dates and risk flags. The listing also says that every term is linked to its highlighted clause in the PDF, so she could check the summary against the lease. She would get the plugin through the listing's "Add to Claude" button.